**Q: I'm new to license reviews. All our dependencies look permissive, but we never shipped a file crediting the authors. How would Anthropic's ip-legal `/oss-review` skill treat that?**

A: It would rate the finding 🟡 Medium. Permissive licenses such as MIT, BSD and Apache-2.0 still require attribution, and `/oss-review`, part of the claude-for-legal repository, uses Medium when those requirements haven't been wired into the build. Its examples are a missing NOTICES file and a missing LICENSE in the distribution. Medium also covers transitive copyleft, meaning a copyleft package pulled in through another dependency's own tree, when it sits in a position that may or may not trigger its obligations depending on how the library is consumed.